**Storage ownership decides who does the reviewing**

A publisher using a manuscript feedback tool proposes a split: it will keep the retained Claude conversations in its own S3 bucket, while the tool's vendor takes care of any review work. The vendor serves Claude through Amazon Bedrock.

On an Enterprise Frontier Safeguards (EFS) platform the two roles go together. For each eligible end customer, someone holds the S3 bucket and KMS key, and that same party reviews Safety Cases.

| Holder of bucket and key | Data stored in | Reviews Safety Cases |
| --- | --- | --- |
| The platform | The platform's bucket | The platform |
| The end customer | The end customer's bucket | The end customer |

The publisher therefore chooses between holding the bucket and key and reviewing the cases itself, or leaving both to the vendor. The choice is made per end customer.